**First week with the Claude API! Can Claude Sonnet 5.5 look at a photo of my whiteboard sketch and send back a cleaned-up picture?**

It can handle the first half. Claude Sonnet 5.5 accepts text and images as input, so the whiteboard photo can go in along with your instructions. Its output is text, which means you can ask for a written description or a transcription of the sketch, but you won't get an image back.

When you want your code to check what a model offers rather than relying on memory, use the Models API. It lets you query the limits and capabilities of Claude Sonnet 5.5 (`claude-sonnet-5-5`) programmatically.